**From a user's label to an API field**

A user at an eligible Claude Enterprise organization labels a remote session with a cost code, which is allowed for their own sessions that aren't part of a project. The Claude Compliance API then reports that label from `GET /v1/compliance/apps/sessions/remote` and from `GET /v1/compliance/apps/sessions/remote/{session_id}/messages`. Either call fails as a whole with a 503 when a session's labels are unreadable, and the remedy is retrying with backoff. The labels arrive in a `tags` object shaped like the one on chats; for up-to-date values on a single session, read `session.tags` in the transcript response.